In the Anthropic Go SDK, `resp.ToParam()` is a method on the `Message` that `client.Messages.New` returns. It converts that response into a `MessageParam`, the type held in the request's `Messages` slice. A manual tool-use loop, where your own code calls the Claude API repeatedly and runs the tools, uses it to record the assistant turn in the conversation history before any tool calls are processed.

```go
messages = append(messages, resp.ToParam())
```